**Overheard at a whiteboard: why don't the badge and completion counts agree?**

Mei builds a PHP page that feeds Claude Academy results into her company's learning management system. Her company is a Claude Enterprise organization without HIPAA readiness enabled, so it can call the Admin API's enrollments endpoint with a `read:academy` key. An enrollment is one member's record in one course.

**Mei:** My page shows fewer finished courses than people say they took. I count enrollments where `badgeIssuedAt` has a value.

**Dario:** That is the PHP name for `badge_issued_at`. It tells you whether and when the member got the course's badge, which is a different question from completion.

**Mei:** Doesn't finishing always produce a badge?

**Dario:** No. Some courses have no badge at all, and a badge can be deleted or revoked. For completion, check that `status.type` is `completed`. A finished course has a status like `{"type": "completed", "completed_at": "2026-10-08T18:04:00Z"}`.

**Mei:** And for the course column?

**Dario:** You get `course_id`, like `acco_tk9do23ky8ac`, and `course_title`, like "Claude Code 101". There are also `created_at` and `updated_at` timestamps. PHP spells the second one `updatedAt`.

**Mei:** Our Java and Go teams may reuse this.

**Dario:** Java calls methods: `badgeIssuedAt()`, `updatedAt()` and `id()`. Go and C# use `BadgeIssuedAt`, `UpdatedAt` and `ID`.

**Mei:** HR also wants to thank badge earners and see results per department.

**Dario:** Both are jobs for this endpoint, and the badge field is the right one for the thank-you list. If someone just wants to view the organization's report without code, send them to **Org reports** in Claude Academy.